A team lead is reviewing a colleague's pull request that adds an agent to their Claude Code plugin. The summary at the top of the file runs over several lines, lists seven situations and then stops. She wants a clear standard to point to in her comments.

"Agent Triggering: Best Practices", the triggering guide in the agent-development skill of Anthropic's plugin-dev plugin, sets three rules for the `description:` field, which the harness uses to decide when to dispatch an agent. It must be a single line of flat prose within the YAML scalar. It names 2-4 trigger scenarios as noun phrases. It ends with a pointer to the body's "When to invoke" section. The guide's worked example meets all three:

```yaml
description: Use this agent when you need to review code. Typical triggers include user-requested review after a feature lands, proactive review of freshly-written code, and a pre-PR sanity check. See "When to invoke" in the agent body for worked scenarios.
```